`1m`, `1h`, and `1d` are the values accepted by `time_bucket_width` in Claude's Usage and Cost Analytics API (beta). The parameter is optional. Setting it divides each combination of grouped dimensions into UTC buckets of that width, and a row's `starting_at` and `ending_at` then report the bounds of its bucket. With `1d`, one row might run from `2026-09-03T00:00:00Z` to `2026-09-04T00:00:00Z`. A bucket without usage or cost yields no row. Recent buckets can be missing for a second reason: their data may not have arrived yet.